An audit of a bookkeeping assistant on Claude Opus 5.5 flagged every difference between requests as a threat: moved `cache_control` markers, a shuffled tool order, automatic retries, a branch feature. None of them needs work.

Preserved thinking on the Claude API compares each `thinking` block against the prefix that produced it, meaning the system prompt, the set of tools and the earlier messages. Tier 0 changes leave that compared prefix alone:

- `cache_control` markers
- reordering the `tools` array
- server-side threshold compaction and context editing
- a retry
- a regenerate, rewind, restored checkpoint or branch
- editing and resubmitting the latest turn

Switching models is not a prefix edit either. A separate model check decides whether the current model can read a block at all. The auditor can strike all of these items from the report.